**Why the "JSON mode" recipe runs on a legacy model**

Demonstrating prefill requires a model that allows a request to finish with an assistant message. Claude Opus 5.5, Claude Sonnet 5.5, Claude Fable 5.1, and Claude Haiku 5.5, the current models, reject that request shape with a 400. Since the Claude Cookbook's Python notebook on "JSON mode", dated March 3, 2024, teaches prefill as a way to skip the preamble before JSON, it has to use the one model that permits it: the legacy Claude Haiku 4.5, identified as `claude-haiku-4-5`.